`read:compliance_org_data` stops being enough for Plugins API reads once the Compliance API is turned off in a Claude Enterprise setup. In that state, a `GET` request returns `400` when the key holds this scope but neither `read:plugins` nor `read:org_audit`. One kind of key gets a different answer: a key that has no organization of its own receives `404` in place of `400`, and it receives that `404` on every request for as long as the Compliance API stays off.